Building his first request to a Redshift warehouse, a backend developer goes looking for a separate URL path for each operation: one to run a query, another to check on it. He finds none, because the Amazon Redshift Data API sends everything to a single address. According to the API reference in the redshift plugin of Anthropic's claude-tag-plugins repository, the endpoint is `https://redshift-data.${AWS_DEFAULT_REGION}.amazonaws.com/`, with the AWS region filled in, and every call is `POST /`.

The operation is named in a header instead of the path. Each call carries `Content-Type: application/x-amz-json-1.1` and `X-Amz-Target: RedshiftData.<Action>`, where `<Action>` is the action's name. To run SQL, he sends:

```
POST /
Content-Type: application/x-amz-json-1.1
X-Amz-Target: RedshiftData.ExecuteStatement
```

Checking on that statement later means keeping the URL and changing the target to `RedshiftData.DescribeStatement`.